A climbing-gym membership app already identifies every coach with its own ID, such as `usr_abc123`. Coaches connect their chat tools to an agent, and the developer wants each stored set of logins to record which coach account it belongs to. With Claude Managed Agents (beta), those logins live in a vault, a container of credentials for MCP servers (external tool servers), and a vault can carry a `metadata` array. The app's own user ID goes there when the PHP code creates the vault:

```php
$vault = $client->beta->vaults->create(
    displayName: 'Alice',
    metadata: ['external_user_id' => 'usr_abc123'],
);
echo $vault->id . "\n"; // "vlt_01ABC..."
```

`displayName` remains a readable label while `metadata` carries the link to the gym's user record. The returned object's `id`, shaped like "vlt_01ABC...", is the value that later goes into `vaultIDs` when a session is created.